**Q: We use Claude Haiku 4.5, which strips old thinking blocks. So in my token accounting, thinking costs zero context once the response that produced it is done, correct?**

Not during a tool call. Claude Haiku 4.5 is one of the models on which the Claude API strips thinking blocks from previous turns, but a tool use cycle delays that. When Claude produces thinking and then requests a tool, the thinking block stays in the input next to the tool result you send back, and its tokens count toward the context window for that request. It leaves the window only at the next user turn, after the cycle is complete. Your accounting should include those thinking tokens in the request that returns the tool result.